**LlamaIndex `Settings`**

`Settings`, imported from `llama_index.core`, is the object through which the Claude Cookbook RouterQueryEngine notebook (March 1, 2024) configures LlamaIndex in Python. Three attributes are assigned. `Settings.llm` receives the Claude Opus 5.5 LLM, `Settings.embed_model` receives the HuggingFace embedding model, and `Settings.chunk_size` is set to 512.

```python
from llama_index.core import Settings
from llama_index.embeddings.huggingface import HuggingFaceEmbedding
from llama_index.llms.anthropic import Anthropic

llm = Anthropic(model="claude-opus-5-5")
embed_model = HuggingFaceEmbedding(model_name="BAAI/bge-base-en-v1.5")

Settings.llm = llm
Settings.embed_model = embed_model
Settings.chunk_size = 512
```